**Decision Guide: Direct Search or Fred in the Fireflies Connector**

Claude has two ways to handle a request about Fireflies meetings once the Fireflies connector is added. It can look through the meetings itself, or it can hand the job to Fred, the Fireflies AI assistant included with the connector. The listing presents Fred as the route for bigger jobs.

**A narrow request suits direct search.** Claude can locate meetings by keyword, person, date or channel, and it can extract exact quotes with the moment each was spoken. Among the listing's suggested prompts, "Catch me up on the standup I missed this morning" concerns one meeting, and so does "What did we decide about pricing in yesterday's call with Acme?"

**A request that spans many calls matches Fred's description.** According to the Fireflies listing, Fred reads dozens of meetings at a time and compares what was said across them. Two suggested prompts have that breadth: "What are the top objections across our sales calls this quarter? Give me a report" and "Go through this month's customer calls and list every feature request and who asked."

**A request that reaches beyond meetings also points to Fred.** The listing says that Fred pulls in connected apps such as Slack, Gmail and Notion, plus the calendar and the web. "Prepare me for tomorrow's call with Acme from our past meetings and Slack threads" combines meetings with one of those apps.

**Two conditions come with Fred.** Given a question or task, Fred does the work itself, but the Fred permissions must have been kept checked when the user connected, and its sessions can use the user's AI credits.